**`forceLoginGatewayUrl` in Claude Code**

`forceLoginGatewayUrl` is a Claude Code setting that holds the address of an organization's cloud gateway. The Cloud gateway screen that `/login` opens connects to this URL, so nobody has to type the gateway's address. That screen offers no field for entering a URL. When the key has a value, the screen displays the gateway URL and makes the connection as soon as the person presses Enter. When the key is missing, the screen only tells the person to contact their IT administrator.

```json
{
  "forceLoginGatewayUrl": "https://claude-gateway.example.com"
}
```